An IT technician has been asked to set up a throwaway environment where a colleague can experiment with a desktop-controlling agent without touching a real work machine. He needs software that can run a second copy of macOS.

The colleague's project is the computer-use-best-practices quickstart from Anthropic's anthropics/claude-quickstarts repository. Its README says to run the agent inside a disposable macOS VM (virtual machine), and it names two tools that support macOS guests: UTM (https://mac.getutm.app/) and Parallels (https://www.parallels.com/). The authors say they use these tools internally for this purpose. They add that they are not affiliated with either project or company in any way and do not endorse them over alternatives. The technician can treat the two names as tools the authors use, not as a ranking.